**Q: Customer sent only a drawing. How does Claude for Manufacturing get hours from that?**

When the request for quotation is a drawing, the plugin's quoting chain builds the part in Autodesk Fusion from the drawing's dimensions, tolerances and notes. It shows you the model, the tolerance reading and the operation list, and waits for a yes. After approval it derives setup hours and cycle time for each operation. Those figures come from the CAM (computer-aided manufacturing) toolpath where your cutting data is on file, and from the part's features otherwise. A plant without Fusion can still run the chain: it drops to a lower-ranked basis for its estimate, "a rung down the ladder", and says that it has done so.